An admin screen at a furniture catalog service should list connected agents by a friendly name. The designer needs to know how wide to make the column and what to show, because some test rows are blank and one long name stops mid-word.

Both effects follow from the `nickname` claim of a workload authorization grant, the JWT that Claude Managed Agents sends to an authorization server (beta, available by request). The claim holds the agent's name as set by the customer, for example:

```json
{ "nickname": "Ticket triage" }
```

The name is truncated to 64 characters, and the claim might be absent altogether. The column can be sized for 64 characters, and a row without a name needs a fallback such as the `agent_id`. The name must not be used for authorization; an agent is identified by `iss` and `sub` together.